**Postmortem: the connector inventory that went dark (Claude Admin API and Compliance API)**

**Summary.** A Claude Enterprise organization ran an internal dashboard that listed its plugins, connectors, and connector requests. The dashboard read them through the Admin API with a key scoped to `read:compliance_org_data`. One morning it could no longer read any of the three.

**Cause.** An owner had switched off the **Compliance API** toggle, the same control that enabled the Compliance API during setup, in the belief that only the Compliance API endpoints were involved. The toggle reaches further. While it is off, keys cannot use `read:compliance_org_data` to read plugins, connectors, or connector requests through the Admin API.

**Recovery.** The owner switched the toggle on the next afternoon, and the key could read all three again.

**Lasting impact.** The toggle treats four kinds of data in four ways: Activity Feed events, Access Transparency events, local session transcripts, and the Admin API reads described above. The dashboard fell into a category that recovers. Two other categories did not:

- The Activity Feed, the record of organization-wide activity events, began recording again from the moment of re-enabling. The intervening hours were not filled in.
- Local session transcripts, which apply to Claude Enterprise organizations, had no content captured during the outage. Capture picked up from the same moment, and the missing content cannot be retrieved.

The organization was not enrolled in Access Transparency, so that category did not apply.

**Follow-up.** The dashboard's runbook now lists the **Compliance API** toggle as a dependency and states that uncaptured activity and transcripts are unrecoverable.